Permanently deleting data in any organization under a Claude parent organization is possible with one API key scope, and the parent console asks for confirmation before creating a key that has it: `delete:compliance_user_data`. Other jobs in centralized management, an Enterprise plan beta at admin.claude.com, use other scopes. Reading or managing groups and their members calls for `read:rbac_groups` and `write:rbac_groups`. Reaching the Compliance API calls for a compliance scope such as `read:compliance_activities`, usable only while the Compliance API switch is on.